**Thread-level and session-level `stop_reason` at the cap**

`stop_reason` exists at two levels in Claude Managed Agents (beta), and at a session budget the two can disagree. If a thread's last request both crosses the spend cap and completes the thread's turn, its `session.thread_status_idle` event says `end_turn`. The session nevertheless reports `budget_reached`. For detecting a budget pause, the session-level value is the one to rely on.